**Q: We run two Claude workloads: a long-running agent and a one-call classifier over big documents. Should both cost searches land in the same place?**

Probably not, and the round-0 diagnostic will show it. It reads output-token share, turns per task and effort sensitivity before the model × effort grid is run.

If the agent proves output-heavy, multi-turn and effort-sensitive, expect its winner near the low-effort cells of the top rows, and budget repeats there. If the classifier proves input-heavy, single-shot and effort-flat, it belongs to the exception class, where per-token price dominates. Its walk should step down tiers quickly, so budget repeats for the bottom rows. Both searches still enter at the same cell, and these are expectations to confirm on your own eval.